Fatima consults for two organizations and keeps meeting notes in a separate workspace for each. She asks Claude about yesterday's call, then realizes she is not sure which account or workspace is connected, and she wants a way to check and change it.

The notes live in Granola, an AI notepad for meetings. The Granola plugin's listing in the Claude Marketplace includes four account-related tools:

- `get_account_info`
- `give_feedback`
- `sign_out`
- `switch_workspace`

Judging by the names, `get_account_info` fits her question about the connected account, and `switch_workspace` fits moving to the other organization's workspace. The other two are `sign_out` for signing out and `give_feedback` for giving feedback. Whichever workspace she uses, the listing states that Claude only sees notes she can already access in Granola.